**Worked example: triaging automated lead scoring**

This example follows the instructions of the `use-case-triage` skill in Anthropic's claude-for-legal ai-governance-legal plugin, starting from the skill's sample invocation:

```
/ai-governance-legal:use-case-triage "Sales team wants to score leads with AI automatically"
```

Once the proposal is specific enough to classify, Claude opens the practice profile at `~/.claude/plugins/config/claude-for-legal/ai-governance-legal/CLAUDE.md` and searches its use case registry, the company's record of AI uses and their classifications, for a direct or close match.

Suppose the registry already holds an entry that describes this exact use. That is a direct match, and Claude applies the entry.

Suppose instead that the closest entry resembles lead scoring without being identical to it. This is a near match. Claude still borrows the entry's classification, but it tells the user which registered use case it is relying on and warns that the proposal may need its own assessment if its scope is meaningfully different.

A registry result is not the end of the analysis. After the red line check, Claude turns to jurisdictional scope and asks: "Who's affected, and where are they? (Employees / customers / the general public / specific groups.) Which jurisdictions? (Not just where your company is — where the affected people are.)" With the answer in hand, Claude tests the proposal against every regime in the profile's `## Regulatory footprint` section, not only the primary one, and flags any conflict it finds.

Should the affected people turn out to span several jurisdictions, the skill directs that the strictest applicable treatment governs, rather than whichever regime is most convenient for the sales team.